A resource link is a kind of MCP content that has no equivalent among tool results in Claude Managed Agents (beta), and the same is true of an audio block. When a self-hosted sandbox worker wraps an MCP server, serving its tools as custom tools and posting each response back to the agent, content of this kind surfaces as an error. The two types are examples: the behavior covers any MCP content that lacks a tool result equivalent.